**Bug report: workflow dashboard shows one worker, no text and blank phases**

**Product:** Claude Managed Agents (beta), dynamic workflows. Python client working on raw event JSON.

**Observed.** Our agent started a workflow run, meaning a program that it wrote to spread work over many agents in separate session threads. The dashboard, which reads only the session's primary stream, had three faults:

1. Many threads collapsed into a single row.
2. No thread displayed any messages.
3. The "phase" column beside each thread stayed blank.

**Cause 1.** Rows were keyed by `agent_name`, and threads in one run can share it. The unique handle is `session_thread_id`:

```python
if event["type"] in (
    "session.thread_status_running",
    "session.thread_status_idle",
    "session.thread_status_terminated",
):
    rows[event["session_thread_id"]] = event["type"]
```

**Cause 2.** From a run's thread, the primary stream receives those three status events and `session.thread_created`. Message events never leave the thread's own stream, so the message panel must subscribe there.

**Cause 3.** The column can't be filled, because no event or field records the phase that a thread works in. Progress exists at the level of the run, in events like this one:

```json
{"type": "workflow_run.phase_started", "id": "sevt_01def...",
 "workflow_run_id": "wrun_01J8XkN5uT3vHpLqRfWdY2",
 "workflow_run_phase_id": "wrph_01Kd3a1f3",
 "processed_at": "2026-10-09T14:01:46Z"}
```

**Resolution.** We removed the per-thread column and added one progress line per run. It finds the phase name by matching `workflow_run_phase_id` to an `id` in the `phases` array of `workflow_run.created`. The API doesn't guarantee a match, so the line shows the raw ID when none is found.